**Q: Pod-per-session in the Agent SDK hosting cookbook: who creates the pods and who removes them?**

A component called the gateway does both. In the Kubernetes tier of the Claude Agent SDK hosting cookbook (anthropics/claude-cookbooks), the gateway is a FastAPI service that sits between clients and the agent pods. It has three jobs. It creates agent pods on demand by talking to the Kubernetes API, it routes traffic on `/sessions/{id}/messages` to the pod that belongs to that session, and it cleans pods up when their sessions go idle. The gateway is needed because each user session gets its own agent pod, and something has to manage those pod lifecycles.